Marisol, an executive assistant, picked the setting in Claude for Outlook that sounds as if it turns off every prompt. When she asks for a weekly repeating meeting, Claude still stops and waits for her yes. She wonders whether the setting failed to save.

The mode she chose, "Skip all permissions", leaves a few approval requests in place in the Claude for M365 add-ins:

* `set_appointment_recurrence` and `update_writing_style`, both Outlook tools, can still ask before they write.
* `execute_office_js`, the tool that runs a script Claude wrote, can still ask before a mailbox search she has not yet allowed, or before a step that the add-in treats as a security risk.

An administrator with a custom OpenTelemetry collector (Claude Enterprise or a direct-provider deployment) will usually see these calls as `tool.accept_decision` `auto_accept` in this mode. That value is set when the tool starts and does not show whether a card appeared later.